**Is thinking behind a beta method in the Claude TypeScript SDK?**

*I went hunting for a special endpoint to make Claude Opus 5.6 reason first. Which method do I call?*

You call the ordinary one. Adaptive thinking, the recommended thinking mode for Claude Opus 5.6, is requested through the regular `client.messages.create` method with two extra fields:

```typescript
import Anthropic from "@anthropic-ai/sdk";

const client = new Anthropic();

const response = await client.messages.create({
  model: "claude-opus-5-6",
  max_tokens: 16000,
  thinking: { type: "adaptive", display: "summarized" },
  output_config: { effort: "high" },
  messages: [{ role: "user", content: "What is 38 * 217?" }],
});
```

The `thinking` object selects adaptive mode, and `display: "summarized"` opts in to readable thinking text, which Opus 5.6 omits by default. Depth comes from `output_config.effort`, set to `high` here. The other fields, `model`, `max_tokens` and `messages`, are the same as in any Claude API message request.